A headcount reconciliation is ready to forward when its rollup matches how budget owners are held accountable. The principle is to organize output for its reader, and the place to apply it is the prompt. When reconciling the roster, plan, and payroll in Claude Cowork, that means asking Claude to write the reconciliation by cost center.